`.amount("2500")` on the Anthropic Rust SDK's `BetaMonetaryAmount` builder means $25.00 when the value becomes the budget of a Claude Managed Agents (beta) session. The unit is cents, not dollars. By the same arithmetic, `.amount("500")` caps a session at $5. Anyone who reads "2500" as twenty-five hundred dollars overstates the cap a hundredfold.

```rust
let cap = BetaMonetaryAmount::builder().amount("2500").currency(BetaCurrency::Usd).build(); // $25.00
```